# Code Walkthrough: Two Helpers That Protect the Prompt Cache

Anthropic's May 13, 2026 article on computer and browser use with Claude shows two example functions that edit an agent's `messages` array. One limits screenshots, and the other positions cache breakpoints, the markers that define which prefix the prompt cache can reuse.

```python
def prune_old_screenshots(messages, keep_n=3, interval=25):
    image_positions = [
        (msg_idx, block_idx)
        for msg_idx, msg in enumerate(messages)
        for block_idx, block in enumerate(msg.get("content", []))
        if isinstance(block, dict) and block.get("type") == "image"
    ]
    if len(image_positions) <= keep_n + interval:
        return messages

    to_prune = image_positions[:-keep_n][-interval:]
    for msg_idx, block_idx in to_prune:
        messages[msg_idx]["content"][block_idx] = {
            "type": "text",
            "text": "[Image omitted]",
        }
    return messages


def set_trailing_cache_control(messages, max_breakpoints=3):
    for msg in messages:
        for block in msg.get("content", []):
            if isinstance(block, dict):
                block.pop("cache_control", None)

    placed = 0
    for msg in reversed(messages):
        for block in reversed(msg.get("content", [])):
            if placed >= max_breakpoints:
                return
            if isinstance(block, dict) and block.get("type") == "tool_result":
                block["cache_control"] = {"type": "ephemeral"}
                placed += 1
```

`prune_old_screenshots` starts by recording where every block of type `image` sits. If there are no more than `keep_n + interval` of them, it hands the messages back without edits. Past that point, it overwrites a batch of older images with a text block containing "[Image omitted]", leaving the newest `keep_n` intact.

`set_trailing_cache_control` works in two passes. It removes any `cache_control` key already present on message content blocks, then scans from the end of the conversation toward the start and marks up to `max_breakpoints` of the latest `tool_result` blocks as `{"type": "ephemeral"}`.

Using several recent markers rather than one matters because breakpoints can be invalidated. Anthropic lists an image prune, a compaction (replacing history with a summary) and a tool-definition change as causes. When the newest breakpoint is lost this way, an earlier one can still hit, and that prefix is served from cache rather than charged at the full input cost. Anthropic describes this as graceful degradation.